# How to send Claude for M365 Foundry traffic through your own gateway

Claude's Office add-ins for Excel, PowerPoint, Word and Outlook can call Microsoft Foundry without individual Claude accounts, on a connection path called Foundry direct. If your organization reaches Foundry through a gateway or proxy it operates, such as Azure API Management, you can place that gateway in the path.

**1. Find the gateway's base URL.** It must use HTTPS and include the path. If you have already set `ANTHROPIC_FOUNDRY_BASE_URL` for Claude Code, reuse that value.

**2. Set the manifest parameters.**

| Parameter | Value |
| - | - |
| `azure_resource_name` | Your Foundry resource name. Still required; it names the resource behind the gateway. |
| `azure_base_url` | For example `https://ai-gateway.example.com/foundry/anthropic` |
| `azure_api_key` | The key the gateway expects as `x-api-key`. Omit it with keyless sign-in, where each user authenticates with a Microsoft Entra ID token. |

**3. Deliver the new key.** Until the setup wizard accepts `azure_base_url`, add it by hand to the generated manifest URL, or deliver it per user through a bootstrap endpoint.

**4. Check the destination.** Every Foundry request now goes to the gateway:

```
Before: https://<resource>.services.ai.azure.com/anthropic/v1/messages
After:  <azure_base_url>/v1/messages
```

The add-in sends the gateway the credential and headers it would have sent to the resource: the API key as `x-api-key`, or the user's Entra ID token as `Authorization: Bearer` under keyless sign-in.

**5. Move existing users.** Anyone who connected before you set `azure_base_url` keeps calling Foundry directly until they log out and sign in again. Warn them first that logging out deletes saved Claude for Outlook conversations and writing style data.